**When Claude views a huge file through the text editor tool, can I control how much gets shown before it's cut off?**

Yes, with the `text_editor_20250728` version of the text editor tool, released on July 28, 2025. That version adds a parameter named `max_characters`, which controls the truncation length when viewing large files. The parameter is optional, so set it when you want control over that length. Besides adding `max_characters`, `text_editor_20250728` fixes some issues from the previous versions of the tool, which is a further reason to move to it if your Claude API integration uses an earlier one.